**Thinking summary: buffer until the response finishes, or render incrementally?**

Render it incrementally. In a streamed Claude API response, the summary of Claude's thinking can be shown progressively, piece by piece, so your application doesn't need the complete response before it puts the summary on screen. The answer follows. Anthropic's "Streaming thinking summaries" example demonstrates this order.

The text in a thinking block is a summary that a different model writes from Claude's full thinking, and not the raw thinking. If you would rather skip the summary, a `display` value of `"omitted"` sends no thinking text ahead of a streamed answer, so the answer can start sooner. That choice doesn't lower the cost, since the full thinking is billed either way.